**I want my `PreSkillShellCommand` hook to rewrite a skill's command with safer flags through `updatedInput`, or return `"ask"` so I get prompted. Why does the command just get blocked?**

That's the expected result. In Claude Code (v2.1.332 or later), this hook runs before an injected command, a shell command that runs while a skill loads. It can block that command, but it can't approve or change it. Returning any `updatedInput`, or a `permissionDecision` of `"ask"` or `"defer"`, makes Claude Code block the command exactly as `"deny"` would.

`permissionDecision: "allow"` isn't an approval either. It has the same effect as exiting 0 with no decision: the command runs unless another hook blocks it.